**Ending Claude's response at a chosen string**

Sometimes a response from Claude should end the moment certain characters come up. A request can carry a list of such strings, and generating any one of them is enough: Claude halts at once and hands back the text produced so far. The Claude Academy course on Claude with Google Cloud's Vertex AI calls these strings stop sequences, and the list is sent in the request parameter `stop_sequences`.